Waiting, not failing, is what a Claude Managed Agents (beta) session does in a self-hosted environment while no worker claims its work. It simply remains queued. To see why, ask two questions: have any workers polled recently, and how much unclaimed work has piled up? `GET /v1/environments/{environment_id}/work/stats` answers the first with `workers_polling` and the second with `depth` (`Depth` in C# and Go).